Putting Zoom meetings inside one's own app is the job of the Meeting SDK. Bringing in Contact Center falls to the Contact Center SDK, while Phone functionality arrives through the Phone SDK. The Zoom plugin for Claude, in its App Types reference, groups these three SDKs under the name embeds and presents them as options of the General App type on Zoom Marketplace.